A freelance marketer juggles very different clients: a conference organizer, a language-learning app and a maker of kitchen appliances with a new product coming. Each needs a series of emails, and he does not want to plan every structure from nothing.

The email-sequence skill in Anthropic's Marketing plugin, which is designed primarily for Cowork and also works in Claude Code, includes templates for eight sequence types. They are onboarding, lead nurture, re-engagement, win-back, product launch, event follow-up, upgrade/upsell and educational drip. Each template gives a range for the number of emails, a time span and an ordered list of email themes.

The skill describes them as starting frameworks, and it tells Claude to adapt length and content to the user's goal and audience. The freelancer could run `/email-sequence` with event follow-up for the organizer, educational drip for the app and product launch for the appliance maker.